**When a field couldn't be read from the content**

"Couldn't tell" is a legitimate extraction answer in the Claude Cookbook content moderation pipeline, and it differs from false. If a rule depends on a value that is null or missing, the assertion becomes unknown, and unknowns carry through conditions as nulls do in SQL. A rule left unconfirmed in this way yields `needs_review` instead of a confident verdict. For instance, the guide's synthetic bonus-cap rules return that decision when `bonus_amount_usd` is None. The guide's name for this behavior is three-valued logic.